A browser-automation script clicks through the Claude Console for a franchise of pottery studios, adding an encryption key and attaching it to a workspace for the class-booking assistant. It breaks often, and its author wants something sturdier.

On Claude Platform on AWS, adding and attaching a customer-managed encryption key (CMEK) can be scripted without the Console by calling the endpoints listed in the IAM actions documentation. That is the place to look up the calls instead of imitating clicks.

The permissions listed for these steps are `aws-external-anthropic:RegisterKey` to add a key, and `aws-external-anthropic:UpdateWorkspace` or `aws-external-anthropic:CreateWorkspace`, plus `kms:DescribeKey`, `kms:Encrypt` and `kms:Decrypt` on the key, to attach it.

The script should verify its target workspace before attaching. An attached key can't be removed or replaced, and attaching turns on Access Transparency, which can't be turned off.